**Did Claude call the tool or answer by itself?**

For a prompt like "What is 72°F in Celsius?", Claude might run your custom converter tool or reply from its own knowledge. The Claude Agent SDK lets you check by looking at the messages that `query` yields before the final `ResultMessage`. Tool calls made during a turn are recorded in `AssistantMessage` objects, one `ToolUseBlock` per call, so print those first. In the Python SDK:

```python
async for message in query(prompt=prompt, options=options):
    if isinstance(message, AssistantMessage):
        for block in message.content:
            if isinstance(block, ToolUseBlock):
                print(block.name, block.input)
```